`scroll_to`, a browser tool in the Claude Messages API, scrolls an element into view. Its `target` is a `BrowserRefTarget`, an object with `type: "ref"` and a `ref` string such as "ref_7" that identifies an element on the page. This differs from the related `scroll` tool, whose target must be a coordinate in the viewport.

```json
{
  "target": { "type": "ref", "ref": "ref_7" }
}
```